**What turning off Claude Opus 5 does to Claude in Slack**

An IT administrator at a logistics company on the Enterprise plan is trimming the list of models that staff can use. Before switching one off, he wants to know whether anything will break for colleagues who mention `@Claude` in Slack.

On the Enterprise plan, admins can turn a model off for the whole organization. For Claude Tag, the Slack form of Claude, turning off Claude Opus 5 has a specific effect. While it is off, Claude declines any channel task that needs a personal connector, meaning a connector from the requester's own claude.ai account. Its reply explains that the organization has turned off Claude Opus 5, which it needs in order to use personal connectors in Slack. Claude keeps doing other work in the channel during that time. If staff rely on personal connectors in channels, he should leave Claude Opus 5 on.